**Covering members on other email domains**

Consider an organization with some members whose addresses use a domain that its parent organization has not verified. To capture those members' account activities, such as email link or social login sign-ins, the step to take is verifying that domain, a step that can have effects on SSO. This requirement comes from the Compliance API Activity Feed on Claude Platform, which limited account-level recording to verified domains in its November 13, 2026 change.